Research preview tunnels are MCP tunnels in claude.ai that have a separate upgrade path in Claude Enterprise. Any one of three signs on the tunnel's page marks one: a **Beta** badge, a **Beta token** label, or the absence of a **Connect tokens** section. Read the guidance on upgrading from research preview before following the standard expiry and renewal procedures. A leaked credential is the exception, because responding to it comes first.